At a game studio, IT administrator Tomás has been pasting a proxy address and token into chat each time a programmer installs Claude Code. He wants all forty machines configured without that chore.

His job is an LLM gateway rollout. An LLM gateway is a proxy that an organization runs between Claude Code and the model provider, and rolling one out is administrator work with two parts: deploying the gateway and distributing its configuration. The checklist "Roll out an LLM gateway for your organization" covers both. For distribution, Tomás can deliver the address and credential through managed settings, device management, or an `apiKeyHelper`, and Claude Code picks them up at startup.

One conflict matters. Managed settings that include `forceLoginMethod` or `forceLoginOrgUUID` cannot coexist with `ANTHROPIC_API_KEY`, `ANTHROPIC_AUTH_TOKEN`, or `apiKeyHelper`. To use gateway credentials, Tomás must remove both settings, and `forceLoginGatewayUrl` too.